**Q: Which IAM actions for creating, listing and removing Managed Agents environments on Claude Platform on AWS?**

Six actions handle the environment object itself, each with the `aws-external-anthropic` service prefix:

| Route | IAM action |
| --- | --- |
| `POST /v1/environments` | `CreateEnvironment` |
| `GET /v1/environments` | `ListEnvironments` |
| `GET /v1/environments/{id}` | `GetEnvironment` |
| `POST /v1/environments/{id}` | `UpdateEnvironment` |
| `POST /v1/environments/{id}/archive` | `ArchiveEnvironment` |
| `DELETE /v1/environments/{id}` | `DeleteEnvironment` |

Archiving and deleting are separate permissions, so grant whichever your removal flow calls. For auditing in AWS CloudTrail, look for Data events: every environment route is classified that way, including the work routes under `/v1/environments/{id}/work`.